**Compromise response (MCP tunnels, Claude Enterprise)**

The compromise response is the Claude Enterprise procedure that shuts an MCP tunnel down and puts a replacement in its place. It addresses a specific threat: an intruder who holds both the tunnel's connect token and a certificate's private key, taken from the tunnel stack that the organization runs in its clusters or hosts. With that pair, the intruder can operate a proxy that Anthropic trusts and read the requests that the organization sends.